# Listing a workspace's rate limits with Terraform

The Anthropic Terraform provider, published as `anthropics/anthropic` and in public beta, includes a data source named `anthropic_workspace_rate_limits`. It lists the rate-limit entries of a single workspace. One argument is required: `workspace_id`, a String holding the ID of the workspace. The results arrive in a read-only list called `items`.

```hcl
variable "workspace_id" {
  type = string
}

data "anthropic_workspace_rate_limits" "example" {
  workspace_id = var.workspace_id
}
```

Three optional arguments shape what comes back. `group_type` (String) filters by the type of rate-limit group and takes one of six values: "batch", "files", "model_group", "skills", "token_count" or "web_search". `max_items` (Number) caps how many items are fetched; leaving it unset, or setting it to 0, fetches all of them. `include_inherited` (Boolean) widens the listing. Without it, each item shows only the limiter types for which the workspace has a workspace-level override. When it is `true`, the values inherited from the organization appear as well, including groups that have no override, and each value is marked by `source`.

Every entry in `items` carries five read-only attributes:

| Attribute | Meaning |
|---|---|
| `group` | The rate-limit group the entry's limits apply to |
| `limits` | The workspace's limiter values for that group |
| `models` | Model names the entry's limits apply to |
| `rate_limit_id` | The `id` of the organization's RateLimit entry that this entry applies to |
| `workspace_id` | The ID of the workspace this entry applies to |

The name `workspace_id` therefore appears twice: once as the required input and once inside each returned entry.